**`EnvironmentWorker` is absent from five SDKs**

`EnvironmentWorker`, the helper that polls, dispatches and executes tools for a self-hosted Claude Managed Agents (beta) environment, exists in Python, TypeScript and Go. The Java, Ruby, PHP, C# and Rust SDKs have neither it nor the poller. Build the worker in one of the three supported languages, or run the `ant` CLI worker, keeping in mind that the CLI mounts no memory stores. All of these ready-made options exclude Claude Models on Google Cloud (Anthropic managed). In Python the helper is imported like this:

```python
from anthropic.lib.environments import EnvironmentWorker
```